**Q: My understanding is that customer data going through the Box Agent's document creation isn't used for training. Correct? And what did Box's security team have to review?**

That's correct, according to Anthropic's Box case study. Document creation in the Box Agent, Box's AI agent, runs under Box's existing Anthropic agreement, which contractually ensures that customer data isn't used for training. The containers that execute skill code are short-lived and last only minutes. Box ran the capability through its existing LLM gateway and added only file upload and file download, so the review for Box's security team was about two new data paths, not a new trust boundary.